Sofia's team handles retries in their own application: when Claude Fable 5 blocks a request, their code resends it to Opus 4.8. Their prompts share a large cached prefix, and she wants the resend charged at the cheaper rate for reading cached content rather than as a fresh cache write.

The Claude API supplies a token for this. When server-side fallback (the Messages API's automatic retry feature) is not in use, the `stop_details` object of a classifier block also includes a `fallback_credit_token`. A classifier block is the HTTP 200 response with `stop_reason: "refusal"` that Fable 5's safeguards produce. The token is used to bill the fallback model request as a cache read. Fallback credit is a beta, named in Python as:

```python
FALLBACK_CREDIT_BETA = "fallback-credit-2026-06-01"
```

Sofia need not redeem the token by hand, because the Anthropic SDK's fallback middleware does it for her.